When an agent is flagged in self-hosted Claude Managed Agents, an administrator will want to know what was found, what evidence supports it, and what fix is recommended. All three appear after two selections: a risk first, then a session. Both are made on the **Risk detection** page, where the results of session checks are listed in the server's console.